**Our backend is Spring and plain Java. A coworker says we'll have to hand-write HTTP calls to reach Claude. True?**

No. Anthropic publishes a Java SDK that lets Java applications work with the Claude API directly. You assemble each request with the builder pattern: start from a `builder()` method, chain the settings you need, and finish with `build()`. For a message, that looks like this:

```java
MessageCreateParams params = MessageCreateParams.builder()
    .maxTokens(1024L)
    .addUserMessage("Hello, Claude")
    .model(Model.CLAUDE_OPUS_5_6)
    .build();
```

The Anthropic Java SDK handles both styles of execution. Synchronous operations suit code that should wait for Claude's reply before moving on, and asynchronous operations are there for code that shouldn't block while a request is in flight.